**I'm writing the label for the panel where streamed thinking appears in our Claude API app. Draft text is "Claude's complete thoughts." Accurate if we follow Anthropic's streaming example?**

Change the label. What Anthropic's "Streaming thinking summaries" example puts in front of the user, as it arrives, is a summary of Claude's thinking. A heading that promises complete thoughts would misdescribe that content.

Wording such as "Thinking summary" or "Summary of Claude's thinking" matches what the panel holds. In the example, that summary is shown while it streams in, and the answer comes after it, so the label belongs on the first of the two things your users see.